**Checking whether an organization needs to act on 30-day retention**

An organization can tell whether it has anything to configure by asking whether it uses zero data retention (ZDR). Three setups count: ZDR workspaces in Claude Console, Claude Code with ZDR in Claude Enterprise, and ZDR access to Claude through AWS Bedrock, Google Cloud Agent Platform, or Microsoft Foundry. Without one of these, nothing changes and no setup is needed. Organizations in one of the three groups are the ones affected by Anthropic's covered-model retention policy, which from June 9, 2026 retains prompts and outputs of Mythos-class and other designated models for 30 days.